Claude for Outlook in Outlook on Mac needs the Reading Pane set to Right or Below in the View menu, because Microsoft states that add-ins are unavailable otherwise. After selecting a message, select Claude on the toolbar. If Claude is not on the toolbar, select the toolbar's ellipsis button and then select Claude. The add-in on Mac also requires macOS 13.3 or later and a Microsoft 365 subscription.